An online language tutor is building a longer promotional video from several shorter segments, with the same narrator's voice carried through all of them. She put the instruction against music and captions in the first segment's prompt only and assumed it would hold for the rest.

The QuickDesign skill in the anthropics/claude-plugins-community repository says it will not. For multi-segment Seedance 2.0 reference-to-video (R2V) videos, voice continuity comes through `--reference-audio`, but according to the skill that continuity does not carry the music and subtitle suppression from one segment to the next. Without the lines, Seedance R2V's defaults are to layer music under the voiceover and burn in hallucinated subtitles when a prompt has quoted speech.

The skill therefore says to include both lines in every segment's prompt:

```
No music score. No subtitles or on-screen text.
```